When an Etsy seller asks what ranks for a keyword, one answer is to look at the top listings for that search phrase: how their titles are written, how their tags are written and what prices they set. The seller can also get words suited to their own product. The Claude marketplace listing for the Keyword Research for Etsy plugin gives this work to a skill called learn-from-top-listings.